**Where do I find the test data for the Managed Agents expense approval demo in the Claude cookbooks?**

It lives in the `managed_agents/example_data/gate` folder of Anthropic's claude-cookbooks repository on GitHub. That folder supplies the example titled "Gate, expense approver", part of the cookbooks for Claude Managed Agents, Anthropic's hosted runtime for stateful, tool-using agents. The data has two pieces: `policy.yaml`, the expense policy, and `inbox/receipts.jsonl`, which holds twelve sample receipts. The folder's README names `CMA_gate_human_in_the_loop.py` as the code that uses them, with an agent classifying each receipt against the policy.